**I've used Chronograph for years. When the budget vs. actuals agent in the Chronograph GP plugin for Claude compares actuals with plan, which part of the data does it go through?**

It goes through the Scenario field in Chronograph company metrics. The agent, named `chronograph-budget-vs-actuals-variance`, is described in the plugin's marketplace listing as one that "compares portfolio company actuals to plan via the Chronograph company-metrics Scenario field and flags off-plan companies." Two things come out of that: a comparison of each portfolio company's actual results with its plan, and flags on the companies that are off plan. The data it relies on is company metrics, whereas the plugin's markup/markdown and TVPI attribution agents use Chronograph investment metrics.